In a TypeScript program that streams from the Claude API, `process.stdout.write()` is the recommended way to print each text delta, the small piece of new text that a `content_block_delta` event carries. Writing deltas this way flushes the output, so every fragment is displayed immediately as it arrives.

```typescript
const stream = client.messages.stream({
  model: "claude-opus-5-6",
  max_tokens: 64000,
  messages: [{ role: "user", content: "Explain how tides work" }],
});

for await (const event of stream) {
  if (
    event.type === "content_block_delta" &&
    event.delta.type === "text_delta"
  ) {
    process.stdout.write(event.delta.text);
  }
}
```